`ANTHROPIC_AUTH_TOKEN` is the environment variable that holds your single sign-on token when you send requests to a self-hosted Claude Managed Agents server. Set it in a terminal that points at your server, and unset `ANTHROPIC_API_KEY` in that same terminal. The token itself comes from the terminal login command, which prints one when you add `-print-env`. That command takes either the server's `https://` address or a port forward to `127.0.0.1`.